**We run our own workers against self-hosted Claude Managed Agents on Kubernetes, using an environment key that I created by hand. Running `helm upgrade` will refresh that one too, correct?**

It won't. The Helm charts renew only the key that they created. A key that you made yourself has to be replaced with the admin CLI, `cma-server-admin`, which sits at the top of the release archive. The replacement has three stages:

1. Create a new key for the same environment with `mint-key`.
2. Move your workers to it by setting `ANTHROPIC_ENVIRONMENT_KEY` and restarting each process that polls.
3. Revoke the old key with `revoke-key` once no worker uses it.

Environment keys are valid for 365 days, so finish before the old one expires.